Progressive disclosure is the staged way that Claude Skills load. When Claude works on a task, it first scans a Skill's metadata, which is the description at the top, to see whether the Skill is relevant. The full instructions load only if the Skill matches the task. Reference files come last and load only when they are actually needed. This staging keeps Skills efficient.